Context length for Voyage AI by MongoDB's text embedding models, multimodal embedding models, and rerankers is 32,000 tokens, with a single exception. `voyage-law-2`, the model optimized for legal retrieval and retrieval-augmented generation, is limited to 16,000 tokens. The 32,000 figure covers models such as `voyage-4`, `voyage-finance-2`, `voyage-multimodal-3.5`, and `rerank-3`. The contextualized chunk models, `voyage-context-4` and `voyage-context-3`, are a separate family with their own limits.